**Q: My database lookup tool threw an exception and the whole Claude Managed Agents script died. I figured the error would just go back to the agent?**

With the simple Python streaming loop for custom tools, it doesn't. That loop stops when a tool raises an error, and it also stops when sending an event fails. The reference custom tool loop covers both cases. It catches the exception and reports it in a `user.custom_tool_result` with `is_error` set:

```python
is_error = False
try:
    text = await call_tool(call.name, call.input)
except Exception as error:
    text, is_error = f"Tool failed: {error}", True
```

Here `call_tool` is the `async` function you write. Failed sends are retried after 10 seconds, with exceptions: a 401 or 403 is raised, and other statuses below 500, apart from 408, 409 and 429, are dropped because retrying can't change the answer.